**Questions and answers on configuring the QuickDesign CLI**

*How can a user tell which account the QuickDesign CLI (`@quickdesign/cli`) is using?*
`quickdesign whoami` shows the active user and the token's expiry, and it performs a live ping.

*How is the saved token removed?*
`quickdesign logout` deletes it.

*Which command reads or edits the config file?*
`quickdesign auth config`, followed by `show`, `get`, `set` or `path`. A developer working against a local server can view the config and then change the base URL:

```bash
quickdesign auth config show
quickdesign auth config set baseUrl http://localhost:3001
```

*Does `QUICKDESIGN_SUPABASE_URL` affect image or video commands?*
No. It overrides the Supabase REST base, which defaults to the production project, and only the `design` subcommands use it.

*What does `QUICKDESIGN_SUPABASE_ANON_KEY` hold, and what depends on it?*
It holds the Supabase API key. Token refresh relies on that key, and so do the `design` subcommands. Those subcommands call PostgREST, the REST interface to the Supabase data, directly, and row-level security limits the data to the user.

*Is the old key format still accepted?*
Yes. Both the legacy anon JWT and the new `sb_publishable_...` key work.

*What should be done after the Supabase key is rotated?*
The binary ships with a production default, which can be overridden. Set the environment variable to the new key, or store the key in the config file:

```bash
quickdesign auth config set supabase_anon_key <key>
```